On Monday morning, Aisha wants to pick up Friday's Claude Code conversation about a database schema and push it in a riskier direction. Claude Code isn't running yet, and she would like Friday's record to stay exactly as she left it.

She can branch straight from her shell. Branching makes a copy of the conversation and puts her in the copy, with the original preserved. On the command line it is done by adding `--fork-session` to either `--continue` or `--resume`. Since Friday's session is the most recent one in the current directory, she runs:

```bash
claude --continue --fork-session
```

For an older session, she would pair the flag with `--resume`:

```bash
claude --resume <name> --fork-session
```

The fork receives its own session ID. Because it runs as a new process, it begins without any "Allow for this session" permission grants, and Aisha approves those again there.